Token Weather is a Claude Code mod in anthropics/claude-code-playground that labels context-window use with one of five forecasts, shown in the band above the prompt. The label depends on the percentage of the window used:

| Used | Forecast |
|---|---|
| under 25% | ☀ Clear |
| 25–49% | ☁ Cloudy |
| 50–74% | ☂ Showers |
| 75–89% | ☇ Storm |
| 90% up | ↯ Compact soon |

A session at 18% therefore reads Clear, and one at 67% reads Showers.